How can a program tell that an agent's output is ready to download from Claude Managed Agents (beta)? It checks whether the file is listed, because any file that appears has finished uploading. The session becoming idle is weaker evidence: the listing can lag it by a few seconds. If a file that the agent wrote to `/mnt/session/outputs/` is absent, wait briefly and repeat the request for the session-scoped Files API list.